**How to Review the Study-Specific Choices in a Drafted Safety Section**

The clinical-trial-protocol skill in Anthropic's healthcare plugin (anthropics/healthcare) fixes some safety details and leaves others for each protocol to specify. These steps check a draft produced by its Step 4 subskill.

1. **Confirm the laboratory basics.** Look for a complete blood count with differential on an automated hematology analyzer, with no fasting required, and a comprehensive metabolic panel. Creatinine clearance should be calculated by the Cockcroft-Gault equation, and local lab normal ranges should serve as reference ranges.

2. **Decide on the optional labs.** Urinalysis and the coagulation tests PT/INR and aPTT belong in the draft if they are relevant.

3. **Check the ECG text, if ECG is required.** The draft should specify a 12-lead electrocardiogram, state whether the corrected QT interval (QTc) uses the Fridericia or the Bazett formula, and define a prolongation threshold. QTc >480 ms or an increase >60 ms from baseline is the skill's example.

4. **Check the cardiac text, if cardiac assessments are required.** Left ventricular ejection fraction (LVEF) is measured by echocardiogram or MUGA scan, and an LVEF decline threshold for dose modification or discontinuation must be defined.

5. **Count the adverse event subsections.** Protocol Section 8.3 runs about 300 lines, and the skill marks it critical that 8.3.1 through 8.3.9 all appear with complete regulatory definitions.

6. **Verify the collection window in 8.3.4.** One starting point, informed consent or first dose, must be named, and events between the two are recorded as baseline conditions. Drug studies stop collecting 30 days after the last dose. Device studies may specify 90 days, 6 months or the final visit, and long-acting agents or biologics may extend the period. Related serious adverse events are still collected after the 30 days.